A build engineer contributing to anthropic-sdk-python plans to adjust an automation workflow, bump the version number and add a changelog entry, all in one pull request. Each of these edits touches a file that a tool rewrites.

The workflows in `.github/workflows` and the file `.stats.yml` are owned by the SDK's code generator. The repository's CLAUDE.md says to avoid editing them, because the next codegen push rewrites them and a change tends to conflict.

The version and the changelog belong to release-please, the release automation. It writes `src/anthropic/_version.py`, `.release-please-manifest.json` and `CHANGELOG.md`, and it rewrites them in each release PR, so a manual edit is overwritten or conflicts with it. The engineer drops the workflow, version and changelog edits from the pull request.